Trying out the browser console of self-hosted Claude Managed Agents on a single machine doesn't require the full sign-in setup, because the release includes a mock sign-in provider for that purpose. Otherwise an administrator does the setup, once. Single sign-on comes first, along with the terminal login. HTTPS for the console follows, and the last step puts the console's address into the identity provider application. Together these three steps make up console sign-in setup.